**Where does the `sub` get saved after a first Claude sign-in? Simplest thing seems to be the current session's user.**

*New to account linking, so go easy.*

That shortcut is the one to avoid. In Sign in with Claude, a Beta Service, `sub` is the ID token claim that identifies a person to your app, and later sign-ins find the account by it. A browser being logged in to an account is never enough reason to store the `sub` there. For a new `sub`, save it on the account that you just created because none had the email address, or on the existing account with that address. The existing account qualifies when `email_verified` is `true`, or, if the claim is absent, after the user logs in to it once. Then start your own session.